`ENABLE_PROMPT_CACHING_1H` matters to Claude Code subscription users mainly once they draw on usage credits. Within included usage, Claude Code already requests the 1-hour prompt cache TTL (time to live) automatically on the main conversation. Subscription users who are drawing on usage credits can set the variable to `1` to keep the 1-hour TTL. Cache writes with the 1-hour TTL are billed at a higher rate.

```bash
export ENABLE_PROMPT_CACHING_1H=1
claude
```